**Claude models marked "Not available" for extended output in batches**

The extended output batches beta, which raises a model's maximum output in batches, is not available for five Claude models:

| Model | Max output tokens |
| --- | --- |
| Claude Opus 4.5 | 64K |
| Claude Haiku 4.5 | 64K |
| Claude Opus 5.6 | 128K |
| Claude Sonnet 5.6 | 128K |
| Claude Mythos Preview | 128K |

For these models the listed maximum, which covers thinking and text together, can't be raised through the beta.